**The preferences file in the daily-brief quickstart**

The daily-brief quickstart lives at `managed-agents/daily-brief` in Anthropic's `anthropics/claude-quickstarts` repository on GitHub. It defines an agent that runs on Claude Managed Agents as a scheduled deployment, reads Slack channels and GitHub pull requests, and posts one short brief to a Slack channel every weekday morning. The reader's instructions for that brief are kept in a preferences file, and the quickstart supplies a template for it called `preferences.example.md`. The Slack IDs, channel names, GitHub login and repository in the template are placeholders, such as `U0456789123`, `#example-brief`, `your-login` and `example-org/example-repo`.

The template is a Markdown document with nine headed sections, in this order: Reader, Destination, Sources, Length, Mentions, Retired topics, Exclusions, Temporary rules and Stop condition. Two of them start out empty. Retired topics reads "None yet." and Temporary rules reads "None." followed by a note on the format for adding one.

Access to the file is one-sided. The agent reads it at the start of every run but has no ability to edit it. The person who owns the brief makes changes either in the Console or with the script `scripts/seed-preferences.sh`, and the next run follows whatever was changed.

The last heading gives the user a way to end the briefings through that same file. Its single instruction is:

```markdown
## Stop condition

- Keep running until this line says `STOP`.
```

Because only the user can write to the preferences, the agent cannot put `STOP` on that line itself, and it sees the word at the start of the first run after the edit.